**Will `EnvironmentWorker.handle_item()` wait on the queue until work shows up? And should I filter out items that aren't sessions first? This is for a Claude Managed Agents self-hosted environment.**

No on both counts. `.handle_item()`, spelled `.handleItem()` or `.HandleItem()` in other SDK languages, never polls. It services exactly one work item that has already been claimed from Anthropic's work queue. If you want something that polls and claims continuously, use `.run()`.

Filtering is built in as well. Given a work item that isn't a session, the method ignores it and force-stops it, so your code needs no type check before the call.